**Q: I assumed a smarter Haiku would be a pricier Haiku, so I never moved my agents off Claude Haiku 4.5. Was that wrong?**

In Anthropic's test, the newer Haiku was both more accurate and cheaper. On its Claude Managed Agents task set, Claude Haiku 4.5, run as served, passed 62% of attempts at $0.041 USD in token cost per attempt. Claude Haiku 5.5 at `medium` effort passed 93% at about $0.010 USD per attempt. Counted per passed attempt, that works out to about 84% less.

Each model was run only once on that task set. Before switching, work through the migration guide for Claude Haiku 5.5 and compare score and cost per completed task on your own agent tasks.